`deletion_protection` is an optional Boolean argument of `anthropic_beta_bedrock_agent`, the Anthropic Terraform provider resource for a Claude Managed Agents agent on Amazon Bedrock. Its default is `true`, under which Terraform refuses to destroy or replace the agent, an action that archives it. To destroy or replace the agent, set the argument to `false` and apply that change first.

```terraform
deletion_protection = false
```